Compliance API behavior under Enterprise Frontier Safeguards (EFS, in beta on Claude Platform on AWS) follows three rules. In a Claude Console organization that has EFS, you can't turn the Compliance API off yourself. An organization linked to your Verification Portal profile after you accept the EFS terms can get it too. And when a Claude Console organization has a parent organization, the Compliance API spreads neither to the parent nor to the other organizations under that parent.